**`/api/v1/provisioning/policies`**

In Grafana's provisioning API this path holds the notification routing tree, also known as the notification policies. It supports two methods: `GET` reads the tree and `PUT` writes it. A `PUT` replaces the whole tree, so the grafana-api skill's reference (`grafana` plugin, `anthropics/claude-tag-plugins`) says to `GET` first.

```
GET /api/v1/provisioning/policies
PUT /api/v1/provisioning/policies
```